**Is pasting the refusal text enough for support?**

*My plan was to screenshot the refusal message and describe what happened. The Claude API was supposed to retry on another model and I can't see why it didn't. Will that do?*

A screenshot leaves out the two items to send for server-side fallback, the beta feature behind the `fallbacks` field. The first is the request ID of the affected call. The second is the `stop_details` from its response. Put both in the message.

Reading `stop_details` and `usage.iterations` yourself may settle it first. A `fallback_message` entry means a fallback model ran and declined as well, so rephrase the request. A model named in `recommended_model` was rate limited or overloaded, so call it directly or raise its rate limits.